Anthropic's privilege-log-review skill, in the litigation-legal plugin of the claude-for-legal repository, fixes the wording that Claude must use when the text of a cited authority is unavailable. The required phrase is "could not check", and "confirmed" is never permitted in that situation. The skill explains that a false positive, a citation marked as confirmed without having been verified, is worse than a "couldn't check" because it lets a bad cite through.